The disclosures library in the SEC compliance checklist of Anthropic's Claude for Financial Advisors plugin holds template disclosures in five categories: general advisory, performance, forward-looking, testimonial and third-party rating. The templates are to be adapted to the firm's approved language. The general advisory template reads: "Advisory services offered through [Firm], an SEC-registered investment adviser. Registration does not imply a certain level of skill or training." The checklist reflects the rules as of July 2026.